**Q: New to the Claude Console. My Sign in with Claude app exists now, but where do the logo and website link go?**

Both belong on the OAuth app's **Appearance** tab. Add your app's homepage first, click **Save changes**, and then upload the logo. One more task may apply at this stage. A redirect URI is the address that the browser returns to after sign-in, and the creation form took one. If your product and your connector use different redirect URIs, add the second on the **Settings** tab and click **Save changes** there as well. Signing in with Claude is a Beta Service, so its behavior can change during the beta.